# Briefing for Team and Enterprise Administrators: Claude Code 2.1.354

Several changes in version 2.1.354 of Claude Code, Anthropic's agentic coding tool, depend on an admin, an owner or a configured setting.

**New models on Enterprise.** Claude Opus 5.6 and Claude Sonnet 5.6 are off at first on Enterprise plans, and an admin can turn them on. Once that happens, the model names `opus` and `sonnet`, along with saved 5.5 picks, use the 5.6 models. As of 2.1.354, the default stayed on Opus 5.5 for the time being.

**Claude apps gateway.** The gateway was changed to remain on the 5.5 models. Its `auto_include_builtin_models` option leaves out Opus 5.6 and Sonnet 5.6, and both are refused until an admin lists them under `models`.

**Data retention.** With this release the default Opus became one that requires data retention. The exception is an organization confirmed for zero data retention with that model. To stay on Opus 5.5, set `ANTHROPIC_DEFAULT_OPUS_MODEL`.

**File transfers.** Files can now move in both directions between Claude Code and connectors. Local files can be sent to connectors that support it, and Claude asks before the first file to each connector. Files that connectors offer can be saved in `connector-downloads` under `~/.claude/projects`. Both directions work in the terminal, VS Code and the desktop app, but not with `-p`. On Team and Enterprise, an owner has to turn on File transfers.

**Sandbox paths.** A new setting, `sandbox.filesystem.ask`, holds paths that sandboxed commands can't open until the user allows them on a prompt.